The same "researcher" agent does two kinds of work in a wine importer's sourcing tool: one-off errands from the coordinator, and pieces of large batch jobs. The developer can't tell which is which, because the agent details look identical.

In Claude Managed Agents (beta, `managed-agents-2026-04-01`), the batch jobs are workflow runs from dynamic workflows. When an agent is listed in `workflows.predefined_agents`, its run thread shows that agent's snapshot in `agent`, exactly as a roster agent's delegated thread does. Only `workflow_run_id` separates them. A run's threads carry the run's ID, as do the `session.thread_created` events announcing them. On every other thread, and its `session.thread_created`, the field is `null`. In Python, with threads as dicts:

```python
by_run = {}
for thread in threads:
    by_run.setdefault(thread["workflow_run_id"], []).append(thread)
```

Each run gets its own group, and threads outside any run collect under `None`.